Asset Balances + Time Capsule is the TRES Finance option for viewing balances at a past date. In the backend it generates a report of type `HISTORICAL_BALANCE`, and it reconstructs the balances without requiring a prior commit at that date. The tres-report-advisor skill in the TRES Finance plugin for Claude Code contrasts it with Asset Balances - Archives (`ARCHIVED_BALANCES`), which pulls from an actual commit snapshot, the data collected at that time, and needs that snapshot to exist.